**Sorting exports by file type**

Grace manages software for a marketing agency and wonders whether colleagues mostly take slides, spreadsheets or PDFs out of Claude. The Compliance API answers this through the `export_format` field of `claude_artifact_exported` activities, returned by `GET /v1/compliance/activities`.

The field is one of `csv`, `docx`, `html`, `image`, `markdown`, `pdf`, `pptx`, `text`, `video`, `xlsx`, `zip` or `unspecified`. Here `unspecified` is a real result that means any other format. Values may be added over time, so her Python tally accepts whatever arrives rather than failing on a fixed list:

```python
from collections import Counter

formats = Counter(
    a["export_format"] for a in activities
    if a.get("type") == "claude_artifact_exported"
)
```

She compares `pptx`, `xlsx` and `pdf`, remembering that one export can record several activities.